**Setting `always_ask` on the acting tool**

`always_ask` is one of two ways to protect a risky action in a Claude Managed Agents (beta) session that uses async tools, where the agent calls its tools from scripts. It is set on the tool that performs the action. The other way is to check the approval inside your own code that performs the action. A separate custom tool that asks a person to sign off is not a substitute for either one. The agent keeps working while that request waits, so a refund, for example, can be paid before the person has replied.